**Design note: one send function for a raw HTTP Claude Managed Agents client**

Our shell client for Claude Managed Agents (beta, `managed-agents-2026-04-01`) needs a single routine for these kinds of input, because `POST https://api.anthropic.com/v1/sessions/$SESSION_ID/events` accepts user messages, custom tool results and tool confirmations alike. Each request wraps its payload in an `events` array.

```bash
send_event() {
  curl -X POST https://api.anthropic.com/v1/sessions/$SESSION_ID/events \
    -H "Content-Type: application/json" \
    -H "x-api-key: $ANTHROPIC_API_KEY" \
    -H "anthropic-version: 2026-10-21" \
    -H "anthropic-beta: managed-agents-2026-04-01" \
    -d "{\"events\": [$1]}"
}
```

A prompt goes out as `user.message`. Its text is placed in an array of content blocks:

```bash
send_event '{"type": "user.message", "content": [{"type": "text", "text": "Review the auth module for security issues"}]}'
```

A custom tool is one our client executes. Once the agent calls it and the call is allowed, we run it and return the output:

```bash
send_event '{"type": "user.custom_tool_result", "custom_tool_use_id": "sevt_abc123", "content": [{"type": "text", "text": "No linting errors found."}]}'
```

The ID fields must stay separate in our code. Results use `custom_tool_use_id`, whereas `user.tool_confirmation`, the event that answers a paused call, uses `tool_use_id` for custom tool calls too.

On the reading side, the parser handles server-sent events. It takes the event type from each `event:` line and parses JSON from the `data:` line, which holds `type`, `processed_at` and an `id` with the `sevt_` prefix. Our test fixture is a three-event sequence: `session.status_running`, then `agent.message` with a `content` array containing `{"type":"text","text":"I'll review..."}`, then `session.status_idle` with `"stop_reason":{"type":"end_turn"}`.